For an MCP-app widget to run in older iframe contexts, its module code should live inside an async function that is called at once, known as an async IIFE:

```js
const { App } = globalThis.ExtApps;
(async () => {
  // …
})();
```

The wrapper matters because those older contexts throw when a script uses `await` at the top level of the module. The iframe-sandbox reference of the `build-mcp-app` skill, in Anthropic's mcp-server-dev plugin, records this as the top-level `await` problem.